**What goes inside and outside the browser's container**

Your API key, the loop that calls the model and the toolset object should never live in the same container or VM as a browser the model controls. Inside belong only the browser, a newly created profile without credentials, and two kinds of mounts: the upload roots and the download directory. Each session gets its own container or VM, and the model's other tools get no common filesystem with it. This layout isolates the browser for `browser_toolset_20260801`, the Anthropic Python SDK's browser toolset on `client.beta.messages`.